"Block the request" is a value for "Mode," found under "Failure handling" in the settings for inference hooks, the Claude Enterprise feature that checks prompts against policy on a server the organization hosts. Choosing it means a request is blocked when that server can't be reached, returns an error, or doesn't answer in time. It is not the default: left unchanged, inference hooks lets those requests go ahead without a check.